The "Framework/load issues" entry closes the macOS troubleshooting guide for the Zoom Video SDK, a file in the Zoom plugin within Anthropic's `knowledge-work-plugins` repository. Its first instruction is to validate the embed/sign settings in the Xcode target. Its second is to check compatibility on two points: the architecture and the minimum macOS version.